When an Android app exits the WebView in which it has been showing Zoom Virtual Agent, two tasks remain: closing the view and cleaning references. The instruction reads "Close view and clean references on exit." It is the final item in the Android WebView lifecycle documented by the virtual-agent skill of the partner-built Zoom plugin in Anthropic's knowledge-work-plugins repository.